**Adding to Claude's question card in the VS Code chat panel**

A Claude Code mod that wants to show extra context when Claude asks a question can do so in the VS Code extension, but only above the question card. The card belongs to the panel and stays as the panel draws it. The usual JavaScript technique for changing a detail, calling `next({ ...e, props: { ...e.props } })` with altered props from a `ui.render` hook, has no effect on this card. The render site where these rules apply is `AskUserQuestion`.